An intern building a help bot for a university library prints her message list and notices a gap. It holds the student's question and then the output of her function, with nothing in between to show that Claude ever asked for that function.

The missing entry is Claude's own turn. In tool use with Claude on Amazon Bedrock, Claude's initial response is an assistant message that holds a text part and a `toolUse` part, which is the request to run a tool. Her server must add that response to the message history before it adds the tool results, so that the history stays complete.

The Python notebook in Claude Academy's Amazon Bedrock course does this with a helper named `add_assistant_message()`, called after Claude's initial response arrives. With that step in place, the history runs from the user question to the assistant tool request, and the tool results follow.